**Q: New to this. After Claude reviews my GitHub PR, what will I actually see? What if there's nothing wrong?**

Code Review for Claude Code removes duplicate findings, orders what remains by severity, and posts each one as an inline comment on the specific lines involved. Every finding includes a collapsible extended reasoning section. Expand it to read why Claude flagged the issue and how it verified that the problem is real. When the review turns up no issues, you still get a response: Claude leaves a short confirmation comment on the PR. The feature is on Team and Enterprise plans and isn't available to organizations with zero data retention enabled.